A litigator types a request for an argument on a contract issue and doesn't mention whether it will be filed on paper or delivered on her feet. The brief-section-drafter skill in Anthropic's claude-for-legal repository (litigation-legal plugin) tells Claude to settle that before drafting anything, by asking: "Is this for a written submission or oral argument?" The skill's reason is that the two are different crafts. If she answers that it will be filed, the standard is thoroughness. A written submission should cover the points, develop the authority and anticipate the responses. Oral argument is treated as strategic work instead, so her answer changes what kind of draft the skill has Claude produce.